Lena keeps the software inventory for a development team. A colleague asks to add a Salesforce plugin to Claude Code, and Lena wants to record which of its parts will run on the colleague's laptop.

The plugin is Salesforce Development, which helps build apps and agents on the Salesforce Platform. Under "What's included", its Claude marketplace listing names three components and marks each one "Runs on your computer":

- Salesforce API Context
- Salesforce LSP
- Salesforce Metadata Experts

Lena enters those three names as local components. Her inventory also needs the prerequisites that a developer installs to use the plugin, which are the Salesforce CLI, Node.js LTS and Python 3.8+. The listing also describes the plugin as assisting through Salesforce-hosted MCP servers, alongside its validated skills and the Salesforce CLI.